**Q: New to Claude Code. If I ask a big open-ended question, will Claude kick off deep research by itself, or do I have to do something?**

You have to start it. Claude Code 2.1.218 (July 22, 2026) changed `/deep-research` so that it starts only when invoked manually, and Claude no longer launched it on its own after that release. When you want it, type the command at the prompt:

```
/deep-research
```

If you have read that Claude may decide to launch deep research itself, that describes behavior from before 2.1.218. Run `claude --version` to see which version you have installed.